**Sending old and new names together in Claude Tag**

After `team/docs` becomes `team/docs-old` and a fresh repository claims `team/docs`, a write access list of `["team/docs", "team/docs-old"]` grants both, assuming you may add the newcomer. Including the current name is one route to acceptance. The old name also passes if the original repository was deleted or transferred, or if the Bundle's stored name is already the new one because that list changed after the rename. The Claude Tag API (beta, Claude Enterprise only) applies these exceptions for former names in Update Bundle Repositories.